Rosa runs staff training at a logistics company that has a Claude Enterprise organization. Every month she emails colleagues to ask how far they have got in their Claude Academy courses, then types the replies into a spreadsheet. She wants one command that returns this information.

The List Academy Enrollments endpoint, part of the Claude API's beta organization endpoints, does that. Each enrollment it returns shows one member's progress in one Claude Academy course. With an Admin API key that has the `read:academy` scope, the curl call is:

```bash
curl https://api.anthropic.com/v1/organizations/academy/enrollments \
    -H 'anthropic-version: 2026-10-21' \
    -H "Authorization: Bearer $ANTHROPIC_API_KEY"
```

Only Claude Enterprise organizations can use the endpoint. Claude Platform (Claude Console) organizations cannot, and neither can organizations with HIPAA readiness enabled. The list covers only current members' enrollments that count toward Rosa's organization.